A client of a retirement-focused planner owns a thinly known fund, and the risk platform cannot tell which security the ticker means. The planner worries it will be quietly swapped or vanish from the totals.

Anthropic's Claude for Financial Advisors plugin addresses this in its `/pre-meeting` skill. Each position gets a resolution from the analytics platform's security search. A `unique` result proceeds by its CUSIP, the 9-character security identifier the platform uses. An `ambiguous` or `none` result is never guessed and never silently dropped. The skill instructs Claude to offer the advisor two choices: a proxy security that the advisor names, or explicit exclusion, with the portfolio total visibly adjusted down by that position's value. Claude then says which of the two it is proceeding with, so the planner knows what the figures rest on.